Fatima, an IT lead at a publishing house, is tempted to park every company key in one server file, assuming each will be used only by the connector she built for it. That file is the secrets file of Claude Code's self-hosted Agent Proxy, and it doesn't work that way.

A secret reference on claude.ai is just `secret:<id>`, pointing to an entry in the file. Anyone allowed to edit credentials saved in the organization's settings can point any reference at any entry. That person can then have the entry's secret sent, in a bearer header for instance, to every host in the entry's `allowed_hosts`. Nothing in the file marks what kind of secret an entry contains.

So Fatima reviews who can edit credentials and keeps in the file only the secrets she would trust to all of them.